**Allow both the app and browsers through for Claude for Government**

Permitting only the Claude Desktop app to reach Claude for Government's hosts leaves a fleet rollout incomplete, because users' browsers need to reach the listed hosts too. An IT administrator takes the host list from the Claude for Government documentation and opens it to the app and to browsers alike. This is the network access step of a fleet deployment.